# How to Set Up the human-resources Plugin and Trigger Org Planning

The human-resources plugin, found in Anthropic's `anthropics/knowledge-work-plugins` repository on GitHub, supports people operations work: recruiting, onboarding, performance management, policy guidance and compensation analysis. Its primary target is Cowork, Anthropic's agentic desktop application, though Claude Code can use it as well.

**Step 1: Add the marketplace.** Run this command first:

```bash
claude plugin marketplace add anthropics/knowledge-work-plugins
```

**Step 2: Install the plugin.** With the marketplace added, run:

```bash
claude plugin install human-resources@knowledge-work-plugins
```

**Step 3: Raise an org design question.** The plugin offers both commands and skills. Commands, such as `/draft-offer` or `/comp-analysis`, are explicit workflows that you invoke with a slash. Skills are domain knowledge that Claude uses automatically when relevant, and org-planning is one of these. Its description lists five trigger phrases:

- "org planning"
- "headcount plan"
- "team structure"
- "reorg"
- "who should we hire next"

Those exact words are not the only route. The description also says the skill applies when the user is thinking about team size, reporting structure or organizational design. A question about how large a new team ought to be, or about which manager a group should report to, falls within that wording.